Building something for production with Claude can call for detailed guidance on the particular use case. When that use case is a common one, Anthropic has in-depth production guides on how to build it with Claude. A reader finds their overview at https://platform.claude.com/docs/en/about-claude/use-case-guides/overview, and Claude Platform groups them with its learning resources under the name use case guides.